A loose matching rule on a Linked billing (beta) OAuth app widens the set of tokens that can authenticate as the app. Once a token comes from the selected identity provider and fits the rule, Anthropic's authorization server, `auth.claude.com`, accepts it. To limit this, tighten the match as far as the back end permits, in the **Subject pattern** or the claim conditions on the Claude Console's **Client authentication** tab.